**Changing how Claude Code behaves**

To make Claude Code start with a different model, run certain things without a prompt, stay out of particular files, or look different in your terminal, you change a JSON key in a settings file. Organizations use the same kind of key to enforce their own rules. These keys are called settings. Choose the file with care: Claude Code reads several JSON settings files, such as `~/.claude/settings.json`, and the one holding the key decides who the change affects.